Kwame's agent has to attach a spreadsheet to a grant portal, but the browser runs on a different machine that cannot read the files on his own server. The `file_upload` browser tool in Anthropic's beta Messages API has two fields for naming files, and they suit different setups. `paths` is an array of file paths on the browser executor's filesystem, so it fits files that already sit where the browser runs. `document_ids` is an array of references to files the harness has staged, meant for deployments where the browser executor cannot read the caller's filesystem. Kwame's case is the second one, so the upload should refer to the staged spreadsheet through `document_ids`. Each array has a minimum of 1 item, which rules out passing an empty list, and at least one of the two fields is required.